The scope of `egress.mode`, the sandbox network setting in `cma-values.yaml` for self-hosted Claude Managed Agents on Kubernetes, is the sandbox's own traffic and nothing more. Your server is the component that makes model calls and connects to MCP servers. Both therefore work under `closed`, `gateway` and `publicInternet` alike, and an agent can still send data through them.